The "qualified" zero data retention terms for Claude structured outputs reach one feature beyond schema-shaped responses. Under those terms prompts and outputs go unstored, the JSON schema alone is cached for at most 24 hours after its last use, and Covered Models face restrictions. Because they use the same grammar pipeline, tools marked `strict: true` are covered as well, which is the feature called strict tool use.